`BatchCreateParams.Request.Params` is the only type that `Request.Builder.params(...)` accepts when building a Claude Message Batches API request in the Anthropic Java SDK. A `MessageCreateParams` can't be passed there. The `Request.Params` builder has the same methods, including `.model()`, `.maxTokens()`, `.addUserMessage()` and `.addTool()`.

```java
BatchCreateParams.Request.builder()
    .customId("request-1")
    .params(BatchCreateParams.Request.Params.builder()
        .model("claude-opus-5-6")
        .maxTokens(16000L)
        .addUserMessage("Summarize climate change impacts")
        .build())
    .build();
```